A doctoral student in neuroscience, Tomás studies individual cells from brain tissue. He has several analysis runs to start this week and more to keep an eye on while he writes a chapter with Claude's help. He would like to start and supervise those runs by describing what he wants in the same chat.

The 10x Genomics Cloud extension for Claude, listed in the Claude plugin marketplace, covers this. Its listing says that it lets users launch, monitor and manage single-cell analysis pipelines directly through conversation. That is possible because the extension enables Claude to interact with the 10x Genomics Cloud platform.

For Tomás, the three verbs match his week. He can ask Claude to launch a pipeline, ask later how that pipeline is going, and manage it through further messages. He begins with the "Add to Claude" link at claude.com/marketplace/plugins/10x-genomics-cloud.